**Checking what kind of conversation this tab holds**

After lunch, Ingrid returns to six terminal tabs that all show Claude Code conversations. She cannot remember which ones she opened through agent view, the research-preview screen for background sessions, and which she started by typing `claude`. It matters, because a directly started session ends when its terminal closes.

Inside any conversation she runs:

```text
/status
```

The `Session kind` row gives the answer. In a background session it reads `background job · attached` or `background job · unattended`, depending on whether a terminal is attached. In any other session it reads `interactive`.

Ingrid closes the tabs that show a background job, since those sessions keep running without a terminal. She leaves the `interactive` ones open until their work is finished or she has sent them to the background.